Hundreds of engineers at Noor's company use Claude Code, and throwaway charts and investigation timelines keep piling up as published web pages. Her quarterly reminder asking people to clean up is mostly ignored. She would like personal scratch pages to disappear quickly, while pages that colleagues link to stay around longer.

These pages are artifacts, and on Enterprise plans a retention policy sets how long they are kept before automatic deletion. As an Owner of a Claude Enterprise organization, Noor goes to **Organization settings > Data and privacy** in claude.ai. Two retention periods can be set separately there: one for artifacts that are still private to their author, and one for artifacts that have been shared. She chooses a short period for the private group and a longer one for the shared group. This retention setting is an Enterprise plan feature.